**Q: In a tool use setup, who decides that outside data is needed? Does my code have to inspect each question and work that out before calling Claude?**

Claude makes that decision. After your application sends a question along with instructions for getting external data, the exchange moves to the tool request step. Claude analyzes the question, determines that it needs additional information, and asks for the specific data it is missing. Given a question about conditions in San Francisco, for example, Claude recognizes that it needs current information and requests weather data for that location. Your server's job comes next, when it fetches what Claude asked for.